**Why would a token-count request care about a `signature`? I removed two tools from a saved chat, asked the Claude API for its token count, and got a 400.**

Token counting on the Claude API applies the prefix check, which tests whether everything before a thinking block is still what it was when Claude produced that block. Your `tools` come before those blocks, so the count can fail with the same error a Messages request gets on a model with preserved thinking, such as `claude-opus-5-6`:

```text
Invalid `signature` in `thinking` block. The block is bound to a different conversation.
```

"A different conversation" means different content before the block; sessions and users aren't compared. Resending the same request won't help, because the history still holds your change. The long-term fix is code that only appends to the conversation.